**Q: Got a data privacy question about my Claude work account (Enterprise plan). Who do I ask?**

Start inside your organization. Anthropic encourages members with questions about data privacy in a Claude for Work plan account to contact their organization's account owner or owners. Claude for Work covers both the Team and Enterprise plans, so the advice is identical on either. Much of what affects your data is handled on the organization's side: its designated Primary Owner manages your Work account and all associated data and can request data exports, and the organization's agreement with Anthropic governs your use of the account.